An online bookshop wants fresh descriptions for its back catalog, and nobody is waiting on the results in real time. The developer estimates 10 million input tokens and 2 million output tokens and has to give the owner a cost figure.

Claude Opus 5.6 (`claude-opus-5-6`) has a base price of $4 per million input tokens and $20 per million output tokens. Sent as ordinary requests, the job costs 10 × $4 = $40 for input and 2 × $20 = $40 for output, $80 in total.

The Batch API suits this kind of bulk job because its requests get a 50% discount, applied to input and output alike. For Claude Opus 5.6 that works out to $2 and $10 per million tokens. The same catalog run then costs $20 for input plus $20 for output, or $40.